On the Claude API, the `thinking` request parameter controls whether Claude reasons before it answers, and the value that switches this off depends on the model. Claude Sonnet 5.5 uses the type `"between_tools"`. Claude Haiku 5.5 and Claude Opus 5 use the type `"disabled"`. For each of these three models, the off setting is allowed only when effort is `high` or lower.

For Claude Sonnet 5.5:

```json
{"thinking": {"type": "between_tools"}}
```

For Claude Haiku 5.5 or Claude Opus 5:

```json
{"thinking": {"type": "disabled"}}
```